A vending machine operator sorts one-line customer complaints, such as "took my coins" or "drink was warm", with a script that calls `claude-3-haiku-20240307`. In late February 2026, the technician who looks after it heard the model was on its way out and needed a deadline and a replacement.

That ID is Claude Haiku 3. Anthropic announced its deprecation on February 19, 2026, and scheduled its retirement for April 20, 2026. Deprecation was the advance announcement, while retirement was the later cutoff, which left about two months to move. The recommended migration target was Claude Haiku 4.5, so the job was to switch the script to that model before April 20. The schedule held: on April 20, 2026, Claude Haiku 3 was retired, and all requests to it began returning an error.